Manual approval steps slow updates down, and delay is now the primary risk, according to Anthropic. From that premise follows a rule for the infrastructure that supports AI agents: where an organization can accept the chance that an automated update causes an outage, it should turn automatic updates on for that component. Anthropic gives this recommendation in its guide "Zero Trust for AI agents," in the discussion of configuration integrity.